**The webhook receiver in MCP Events**

The webhook receiver is the endpoint that takes event deliveries from an MCP server in webhook mode, and it may be a forward proxy. The non-normative SDK guidance of SEP-3415 (Events extension, created 2026-10-05) lists its work:

1. Accept incoming POSTs.
2. Look up the secret by `X-MCP-Subscription-Id`.
3. Verify the Standard Webhooks signature.
4. Check that the timestamp is fresh.
5. Route the event to the right subscription iterator.